**A coworker told me to tick "Web search" in Claude's "+" menu, but I don't have that option. Did Claude lose the ability to look things up online?**

If you have the new Claude experience, nothing has been lost. That experience has no web search toggle: Claude searches the web when it helps, so you have nothing to switch on or off. The steps your coworker described, clicking "+" in the lower left corner of the chat window and selecting "Web search," apply where the toggle exists.

One more thing to check on a Team or Enterprise plan account is whether an Owner or Primary Owner has enabled web search for the workspace in Organization settings > Capabilities, which is required first.